A user who runs `/model opus` or `--model opus` in Claude Code and lands on Claude Opus 4.6, with a notice naming the requested and substituted models, may be under an allowlist like `["sonnet", "claude-opus-4-6"]`. This is the newest-permitted-version substitution that `availableModels` triggers on the Anthropic API and Claude Platform on AWS for `opus`, `sonnet`, `haiku`, and `fable`. It needs some allowed version of the family to land on. Otherwise the alias gets ordinary rejection or replacement. Releases before v2.1.205 treated the alias as blocked even if the list allowed an older version.